A `true` in `hosts_truncated` or `ports_truncated` warns that a Claude Tag rule event holds a shortened list. The first flag goes with the event's `hosts` field and the second with its `ports` field, and each is `true` when a long list was cut. Both appear in the Activity Feed events `ccr_agent_proxy_rule_created` and `ccr_agent_proxy_rule_updated`, which describe a domain entry after a change. The Claude Tag API is a beta feature limited to Claude Enterprise organizations.